**Is `ClaudeSDKClient` just a wrapper around `query()` with the same behavior?**

*I've always assumed the two entry points in the Python Agent SDK act the same and differ only in style. True?*

No, they behave differently. Three of the differences concern the session, the conversation, and the connection:

- **Session:** `query()` creates a new session by default, while `ClaudeSDKClient` reuses the same session.
- **Conversation:** `query()` handles a single exchange. `ClaudeSDKClient` supports multiple exchanges that share one context.
- **Connection:** with `query()`, the connection is managed for you automatically, whereas `ClaudeSDKClient` puts it under your manual control.

So two plain `query()` calls in a row run in two separate sessions, and two exchanges through one `ClaudeSDKClient` take place in the same session and context.